Long after a user first signs in to an OAuth app with Claude (a beta feature of Claude Platform), the app may still need a new ID token for that person. It can get one without a second sign-in when a lasting link between the app and the user's Claude account is on record. That link holds until it ends, and either the user or the developer can end it by unlinking the app. The record is called a sign-in connection.